**`includeGitInstructions` in Claude Code cloud sessions**

Setting `includeGitInstructions` to `true`, its default, normally makes Claude Code include two things: the built-in commit and pull request workflow instructions and the git status snapshot. Cloud sessions are an exception for the second item, because they never include the snapshot. In a cloud session, then, a `true` value does not deliver the start-of-conversation summary of the current branch, main branch, git `user.name`, `git status` output, and recent commits.